"Always ask" is a setting that a user can apply to a connector tool, and it holds even in the "Skip all approvals" mode of Claude in Chrome. Skip normally means that Claude doesn't pause to ask and that nothing checks its actions automatically. For a tool set to "Always ask," Claude is built to ask before each use regardless. This affects scheduled tasks: a scheduled task may finish without that tool.